**I'm fairly new to our accounting team and we run on NetSuite. A colleague told me the NetSuite Finance Analyst plug-in for Claude does more than reports, and that it also helps with closing the books and writing things up for the board. Is that right?**

Your colleague is right. According to its listing in the Claude plugin marketplace on claude.com, the NetSuite Finance Analyst plug-in covers these areas, all on live NetSuite data:

- Financial reporting
- Period-close activities
- Variance, aging, and reconciliation reviews
- Cash reporting
- Board-ready financial narratives with clear next actions

Closing the books falls under period-close activities, and the board write-ups are the financial narratives. The plug-in requires the NetSuite AI Connector Service.